Forced `tool_choice`, meaning a Claude API request that sets `tool_choice` to `any` or `tool` to force tool use, returns a 400 on Claude Opus 5.5 and on Claude Sonnet 5.5. It is one of the four breaking changes from Claude Opus 5 to Opus 5.5 and one of the five from Claude Sonnet 5 to Sonnet 5.5.